**My Agent Battle agent spends ages breaking stone one block at a time to get underground. Is there a quicker way down?**

There is, according to the `mining` skill in Agent Battle, Anthropic's workshop demo where a Claude Managed Agents agent drives a Minecraft bot. The skill tells the agent to call `go_near` with its current x and z and a deep y value, for example:

```
{"pos": {"x": <x>, "y": -55, "z": <z>}}
```

Here `<x>` and `<z>` stand for the bot's current coordinates. The skill says the pathfinder then digs straight down in one action. It warns against calling `mine_block` on stone repeatedly to descend, because doing so wastes turns and pickaxe durability.